**Design note: storing and resuming browser sessions**

An application that saves conversations using the Claude API's browser use tool (`browser_toolset_20260801`) and resumes them later resends old blocks with each request. The API checks the toolset entry and all member `tool_use` and `tool_result` blocks across the full conversation before Claude runs. (Members are the toolset's individual tools, such as `left_click` and `zoom`.) One damaged block from an early turn is therefore enough for `invalid_request_error`. Four storage decisions follow.

*Keep `toolset_name` per result.* A schema that drops the field breaks member results, which need exactly `"toolset_name": "browser"`. A schema that fills it in for every row breaks the other results, since the field is rejected on answers to non-member calls.

*Save calls and answers together.* Each member `tool_use` from an earlier turn needs its matching `tool_result`. That includes calls the application never ran because a previous action in the same batch failed. Persist their placeholder answers as well: `is_error: true`, the `toolset_name`, and the text `Not executed: an earlier action in this turn failed.`

*Size images for the long session.* Screenshots and `zoom` images in old results count toward the request's image total, and beyond 20 images a stricter per-image size limit takes effect. The API does not downscale toolset images, so the application resizes screenshots to fit both that limit and the model's image size limits.

*Check the model on resume.* If a session restarts under a different `model` setting, that model must support the toolset, as `claude-sonnet-5-5` does. An unsupported one gets `invalid_request_error` too.